**A colleague told me the Aleph plugin lists separate tools for deleting a dimension and deleting a single dimension value. Is that correct, and is it the same for mappings?**

Your colleague is right. Aleph, the Claude Marketplace plugin that connects Claude to live finance data, lists `delete_dimension` and `delete_dimension_value` as two distinct tools. Mappings follow a similar pattern: `delete_mapping` and `delete_mapping_rules` each appear as their own entry.

Three more deletion tools on Aleph's list are `delete_calculated_item`, `delete_exchange_rate` and `delete_check`. Judging by the names, these seven tools cover dimensions, dimension values, mappings, mapping rules, calculated items, exchange rates and checks.